**Q: What's `mcp_tool_listing` in my response content?**

It is the list of tools that the server fetched from an MCP (Model Context Protocol) server while producing your beta Messages API response. The block's object name is `BetaMCPToolListingBlock`. `mcp_server_name` says which MCP server the listing came from, and `tools` is an array whose entries each carry `name`, `input_schema` and an optional `description`.

```json
{
  "type": "mcp_tool_listing",
  "mcp_server_name": "inventory",
  "tools": [
    {
      "name": "lookup_item",
      "description": "Find an item by SKU",
      "input_schema": {"type": "object"}
    }
  ]
}
```

The server and tool names above are examples. When you continue the conversation, send the assistant message back unchanged with this block included, so later requests use the listing instead of asking the MCP server again.